**Reviewing a teammate's manual tool loop for the Claude Messages API (Python). What should I check for correctness?**

Check four things. The loop continues while `stop_reason` is `tool_use` or `pause_turn`, plus `compaction` if `pause_after_compaction` is set. Tools run only at `tool_use`. Each continuing turn's full `response.content` is appended, which preserves the `tool_use` blocks. Every `tool_result` carries the matching `tool_use_id`.

```python
while True:
    response = client.messages.create(
        model="claude-opus-5-6", max_tokens=16000, messages=messages, tools=tools
    )
    if response.stop_reason not in ("tool_use", "pause_turn"):
        break
    messages.append({"role": "assistant", "content": response.content})
    if response.stop_reason == "tool_use":
        # run_tools is your own helper; it returns the tool_result blocks
        messages.append({"role": "user", "content": run_tools(response.content)})
```

Add a cap on `pause_turn` resumes. Async tools need a different exit rule, since that loop continues past `end_turn` while a call is running.